An engineer on call monitors her company's storefront with Claude and a screenshot tool. When a page fails to load, the error string says little, while the captured picture shows exactly what the visitor saw. She wants Claude to get both.

With the Anthropic Python SDK, her `@beta_tool` function can raise `ToolError` with a list of content blocks: a text block for the message and an image block holding base64 PNG data. `capture` is her own function.

```py
from anthropic import beta_tool
from anthropic.lib.tools import ToolError

@beta_tool
def take_screenshot(url: str) -> str:
    """Take a screenshot of a URL."""
    result = capture(url)
    if result.error:
        raise ToolError([
            {"type": "text", "text": f"Failed to load page: {result.error}"},
            {"type": "image", "source": {"type": "base64", "data": result.screenshot, "media_type": "image/png"}},
        ])
    return result.data
```

This works for function tools like hers. A `ToolError` raised from a browser or computer toolset has only its text blocks sent, so the image block would not reach the model there.